**Q: I've seen both `claude-haiku-4-5` and `claude-haiku-4-5-20251001` in our codebase. Are these two different models on the Claude API?**

No, both names reach the same model. On the Claude API, the model ID of Claude Haiku 4.5 is `claude-haiku-4-5-20251001`, which is a pinned snapshot. The shorter `claude-haiku-4-5` is a convenience alias, and it resolves to that snapshot.

```
claude-haiku-4-5   ->   claude-haiku-4-5-20251001
(alias)                 (pinned snapshot, the model ID)
```

If you want your code to name the snapshot explicitly, write the dated form. This alias relationship describes the Claude API. Other platforms list their own IDs for Claude Haiku 4.5, such as `anthropic.claude-haiku-4-5` on Amazon Bedrock.